The member record that the Admin API returns for a Claude Enterprise organization has six fields:

```json
{
  "type": "user",
  "id": "user_01AbCdEfGhIjKlMnOpQrSt",
  "email": "jane@example.com",
  "name": "Jane Smith",
  "role": "user",
  "added_at": "2026-06-12T09:14:03Z"
}
```

`type` is `"user"` and `added_at` is a timestamp. `role` holds exactly one organization role, drawn from five values: `user` (a standard member), `managed`, `owner`, `membership_admin` or `primary_owner`.